Whether Java code is creating an agent, opening a session or setting up an environment for Claude Managed Agents, the method chain in the Anthropic Java SDK starts the same way. Agent creation reads `client.beta().agents().create`, session creation reads `client.beta().sessions().create`, and environment creation reads `client.beta().environments().create`. The model classes show the same grouping in package names like `com.anthropic.models.beta.environments`. The shared entry point for these three resources is the beta namespace, `client.beta()`.